`occupancy-forecast` is a skill in the Radix Underwriting plugin for Claude that builds a forward 30/60/90-day occupancy view for a Radix deal. It starts from the deal's latest rent roll, the record of a property's units and leases. Only committed changes are used, such as signed future leases, which are scheduled move-ins, and notices to vacate, which are confirmed move-outs.